**Q: Looking up the newest ZDR eligibility list version gave me an empty `data` array today, and a 404 yesterday. What should I check?**

An empty `data` list is a question for your Anthropic account team.

For a 404 error on the Claude API request that finds the newest zero data retention (ZDR) eligibility list version, confirm two things: your company accepted the Platform Zero Data Retention terms, and your credential belongs to the organization that serves your end customers. Access can take a few minutes. If the 404 continues, ask the account team about that as well.

One case needs no fix. Platforms whose end customers apply to Anthropic directly don't get the list, so the 404 is expected for them.